A software architect comparing agent frameworks is unsure whether the choice of framework can be separated from the choice of model. He asks how another company reasoned about it.

Greptile, which builds AI agents that review pull requests, treated the two decisions as linked when it picked the Claude Agent SDK. Its technical intuition was that models and agent harnesses, the orchestration layers that coordinate a model and its tools, are tightly coupled. Co-founder and CEO Daksh Gupta put it this way: "It was clear to us that models and harnesses would be coupled, and the models were the best." He added, "That was a really big advantage for the Anthropic SDK." The ranking of Anthropic's models is Gupta's own judgment. At the time of Anthropic's case study, the model Greptile ran on was Opus 4.5.